The sample hiring report `hiring_decision.md` in anthropics/claude-cookbooks uses two simple formulas. Net burn is monthly gross burn minus monthly revenue, and runway is cash in bank divided by monthly net burn. For the fictional TechStart Inc, $525,000 of gross burn less $290,000 of revenue gives $235,000 of net burn, and $10,000,000 in cash gives a runway of 42.6 months. To find post-hiring runway, the report first takes the one-time hiring costs out of cash and then divides by the new net burn.